**Q: I still see the Dispatch tab on my phone, so I figure it keeps working there and my old chats are safe. True?**

Not quite. After Dispatch, the retired Claude Cowork beta feature, turns off, its tab in Claude Mobile becomes read-only if you have chat history. You can read past chats there for now, so save anything you want to keep. You can't send messages to Dispatch or pair a new phone, and Dispatch notifications stop. In Claude Desktop and on the web, Dispatch doesn't appear anymore.